Freelancer Amara moves between a dozen client repositories and wants her Python time-tracking tools available to Claude in all of them. She doesn't want to install anything into clients' projects.

Adding the tools to Claude Code as an MCP server (a program that gives Claude tools) at user scope does this. Claude Code then runs the start command in every project she opens, so it must work from any folder:

```bash
claude mcp add --scope user timesheet -- \
  uvx --from "mcp[cli]==2.4.0" mcp run /path/to/server.py
```

`uvx` installs the MCP Python SDK in a temporary environment, so the server neither needs nor changes anything in the open project. `==2.4.0` pins a tested SDK version, and `[cli]` adds the SDK's command-line tools. A full path in place of `/path/to/server.py` lets `mcp run` find the file from any project.